Getting less reasoning from Claude Sonnet 5.6, Claude Opus 5.6 or Claude Opus 5.5 cannot be done by switching thinking off, because these Claude API models keep it always on. In the Anthropic Go SDK, both `OfDisabled` (thinking off) and `ThinkingConfigParamOfEnabled` (a thinking token budget) produce a 400 on them, whatever effort level accompanies the request. The setting that does adjust thinking depth, and the one to lower, is `Effort` under `OutputConfig`.